**Q: How should a Zoom Video SDK bot on Linux shut down once its event loop ends? I'm not sure whether to leave the session or tear down the SDK first.**

The Zoom plugin's session-join example leaves first. If `isInSession()` is true, it calls `leaveSession(false)` and waits 500 milliseconds so the leave can complete. After that it calls `cleanup()`, then `DestroyZoomVideoSDKObj()`, and finally deletes the delegate, the object that was receiving SDK callbacks:

```cpp
if (video_sdk_obj->isInSession()) {
    video_sdk_obj->leaveSession(false);
    
    // Wait a bit for leave to complete
    std::this_thread::sleep_for(std::chrono::milliseconds(500));
}

video_sdk_obj->cleanup();
DestroyZoomVideoSDKObj();

delete delegate;
```

When the bot is no longer in a session, the leave and the wait are both skipped.